Advanced type support, syntax highlighting, code formatting and hover information for PHP are available out of the box from one plugin in the Claude marketplace. That plugin works by bringing Intelephense, a language server for PHP, into Claude Code, and it is listed under the name PHP LSP.